Picture a stray script on an internal machine that has network access to the host where your Claude Enterprise MCP tunnel stack runs. If the script can reach the component that decrypts tunnel requests and forwards them, it can reach your Model Context Protocol (MCP) servers too. That component is the tunnel's proxy, and it has no caller authentication. The servers also get no proof of identity from the tunnel itself, because the tunnel performs no authentication to them.